Planning a marketing budget from Claude draws on a group of eight tools. For allocations and scenarios there are `get_current_budget_allocation` and `compare_budget_scenarios`, and for optimization there are `start_budget_optimisation` and `get_budget_optimisation`. Plans have `save_budget_plan` and `get_saved_plans`, alongside `request_plan_promotion` and `get_approval_status`; a plan becomes the workspace default only after separate human approval. The eight form the budget-planning part of the Lifesight connector, and that approval is given inside Lifesight.